**Poor mapping with scArches**

Poor mapping is a troubleshooting entry in the scArches reference that ships with the scvi-tools skill of Anthropic's bio-research plugin. scArches places new single-cell data (the query) onto a pre-trained reference model without full retraining. When the result is poor, the reference names the cause as a query that is too different from the reference data, and it suggests considering retraining with the combined reference and query data. The same document cautions that retraining on combined data does not preserve the reference exactly but may give better results.